**Show me the `except` block for a failed follow-up on a Claude message thread. Does the user have to resend their message?**

For the thread-specific errors below, no: recovery happens inside the same turn. This Python handler wraps a continue request on the Messages API's message threads beta (`message-threads-2026-08-12`). Here `error_code(e)` reads `error.details.error_code` from `e.body`, `replayed` means the last reply came from resending the full conversation in a new thread, and `threaded` means threads are still usable for this chat.

```python
except anthropic.APIStatusError as e:
    code = error_code(e)
    if code == "thread_unsupported_request" or (code == "thread_not_found" and replayed):
        threaded = False
    elif code not in ("thread_not_found", "thread_already_continued", "thread_continue_in_flight"):
        raise
```

Unrecognized errors are raised. Anything else falls through: to a replay if `threaded` is still true, or to a full request without `thread` if it was just cleared.